Two minutes and one use are the limits on the address that Anthropic's `ant` CLI prints for its locally served viewer of a Claude Managed Agents session. Refreshing the original tab is allowed. Opening the viewer somewhere else is not covered by that address, so the command has to be rerun. The command is `ant beta:sessions connect <session-id> --web`. It launches the browser on its own unless `--no-browser` is given, and pressing Ctrl+C is what stops its local server.